TinyFish's web agent, part of the TinyFish plugin for Claude, can run the same task across many sites in parallel. Its marketplace listing presents this for price comparison and shopping. Named uses are comparing prices, checking product availability and stock availability, and gathering ecommerce product data, product listings, job listings and real estate listings.